**Why enabling a connector can require an owner in claude.ai**

When an organization has to accept legal terms every time it enables a connector, the acceptance can come only from a signed-in owner. The Claude API's beta Organization API therefore cannot enable that connector and responds with HTTP status 400. The route that works is for an owner to enable the connector in claude.ai, an action that approves the Connector Request. The code attached to this response is `legal_attestation_required`.